The kickoff event of a Claude Managed Agents (beta) session is the event that starts its work, and exactly one of two types fills that role. `user.message` carries a plain message from the user. `user.define_outcome` describes a deliverable together with a rubric, the criteria it is graded against. The outcome event is the default whenever the session's job is a single checkable deliverable, for example an artifact, a report or a PR. A session is kicked off with one of these events and never with both.